A discount rate of 12-15% is typical for high-growth or high-risk companies, 9-12% for growth companies, and 7-9% for large, stable ones, by the ranges given to Claude for WACC, the weighted average cost of capital that blends the cost of equity with the after-tax cost of debt. The three bands are listed in the dcf-model skill, which Anthropic includes in the model-builder plugin of its financial-services repository for building discounted cash flow valuations in Excel.